**Why an agent needs tools that read**

A particular codebase or running application is unknown to Claude until something shows it. Tools that read the system's current state fill that gap, so an agent has to be equipped with them. Agent performance depends directly on the quality of this context gathering, a principle that the "Claude with Amazon Bedrock" course on Claude Academy sums up as "context is everything".